**How to send a file from a Claude chat to a connected app**

These steps use file transfers with connectors, a beta feature rolling out gradually on Pro, Max, and Ultra plans and off on Team and Enterprise plans until an owner enables it.

1. Connect the destination app from the connectors directory.
2. Identify the file. You can drag it in, attach it, or tell Claude which file you mean, including one that Claude made.
3. Name the destination in plain language, such as "Put this in my Receipts folder."
4. If an approval prompt appears, check both the file and the app before you allow the send.

Expect that prompt on the first file you send to each app. Claude asks then even in Auto mode, and even when the connector's tool is set to "Always allow." Later files to the same app may go without a question, depending on your permission settings.

Claude sends files, not folders. When several files are too large together, ask Claude to send them one at a time. An attached photo may go out as a smaller copy, and photos and videos may carry other metadata, such as the location where they were taken.

If the send fails or you stop it, look in the app before retrying, because the file may already be there. On a phone, keep Claude open on your screen and don't let the screen turn off until the file has finished uploading.

Once delivered, the file is handled under the app's own terms and privacy policy, or under your organization's agreement with the app. Deleting the Claude chat leaves the app's copy in place.